**Q: How do I find out through the Claude API what permissions a role actually grants?**

Use List RBAC Role Permissions, one of three beta endpoints in the Claude API for RBAC (role-based access control) Roles. All three are `GET` requests under `/v1/organizations/rbac_roles`:

```
GET /v1/organizations/rbac_roles
GET /v1/organizations/rbac_roles/{rbac_role_id}
GET /v1/organizations/rbac_roles/{rbac_role_id}/permissions
```

List RBAC Roles, the first, lists the RBAC Roles in the organization. Get RBAC Role, the second, retrieves one role by ID. The third takes the same role ID with `/permissions` appended and lists the permissions that the role grants, which is the answer to your question.